Ahead of a move from the Claude API to Microsoft Foundry, the architect of an insurance claims assistant reviews which behaviors carry over. One item is the code that notices when Claude declines a request and tries another model.

That code covers refusals and fallback. A refusal is a normal response with `stop_reason` set to `refusal`, and fallback resends the request to another model. These platforms are listed as supported and stable:

- Claude API
- Amazon Bedrock
- Amazon Bedrock (bedrock-runtime)
- Claude Platform on AWS
- Claude Models on Google Cloud (Anthropic managed)
- Claude Models on Google Cloud (Google managed)
- Microsoft Foundry

Foundry is included, so refusal handling stays in the assistant. The stable label doesn't extend to every retry method: server-side fallback, where the API retries inside one request, and client-side fallback, a setting on the SDK client, are both still in beta.